A Claude Code skill, invoked as a `/skill`, can hold a long runbook prompt inside the repository. That pairs well with deep links, the `claude-cli://` URLs that open a Claude Code terminal session with text pre-filled from the `q` parameter. With the prompt stored as a skill, `q` only has to name the skill instead of carrying the full instructions. The pre-filled text is still not sent until the person presses Enter.